**Deploy** on a Claude model card in the new Microsoft Foundry portal leads to two paths. **Default settings** makes the hosting decision for you: a model available in both hosting options is configured as Hosted on Azure automatically. **Custom settings** leaves the decision to you. There you expand **Model version settings**, open the **Model version** dropdown, and choose the version labeled with the hosting option you want. The catalog shows each model once, however many hosting options it supports.